**New to the Claude API. My response came back with `stop_reason` set to `tool_use` and no final answer. Did something break?**

Nothing broke. A `stop_reason` of `tool_use` means Claude has decided to use a tool and has formulated a request for it. Your application continues the conversation in three steps, as described in the evaluation data of the Claude Cookbook's retrieval augmented generation guide (July 2, 2024):

1. Extract the tool name and input from Claude's request.
2. Run the tool code client-side, meaning in your own application.
3. Send the outcome back to Claude in a `tool_result` content block.

In this workflow, executing the tool is your code's job, and the `tool_result` block is how Claude learns what the tool returned.